A `tool_call` turn records one tool invocation in a trace file, the per-case transcript of a Claude app eval built with the claude-api skill.

```json
{"role": "tool_call", "name": "get_quote",
 "content": "{\n  \"symbol\": \"AAPL\"\n}",
 "thinking": "Need the current price."}
```

Here `name` identifies the tool, `get_quote`. The arguments go in `content`, pretty-printed and stored as a string, which is why the quotes and line breaks are escaped. `thinking` is optional and holds the reasoning that came before the call.